Reading through a CI log, Olumide finds that a database seeding job ended partway with no error from the seeding script itself. Near the end sits a line of this form:

```
Background command "<description>" was stopped after reaching its background time limit
```

That notice comes from Claude Code, not from his script. A CI job is an unattended session, and in such sessions background Bash and PowerShell commands have a time limit. Once a command reaches it, Claude Code stops the command and emits this message, with the command's description in the quotes. The remedy is within Claude's reach: it can start the command again with a longer `timeout`, up to the 2-hour maximum unless that maximum has been raised. Olumide can mention in his prompt that seeding is slow so Claude asks for more time.